**Appending a Claude reply to history exactly as it arrived**

Saving responses untouched still works after a refused request has moved to another model. Two parties do the tidying. The Claude API discards thinking blocks that the fallback model is unable to read, so thinking from turns without a handover is passed along as is. The handover markers, which are `fallback` blocks, are stripped on your side before sending by the SDK's client-side fallback middleware, a beta feature. How much else it clears from the handover turn itself varies by language, and Python, TypeScript, Ruby, and PHP leave work to you.